Family historians using a genealogy assistant on Claude Fable 5.2 often stop for ten minutes to dig through a box of letters. So that the long transcript stays stored, the developer has been replaying the last question and discarding the answer, paying for output that nobody reads.

Claude prompt caching supports a leaner keep-alive on Claude Fable 5.2, Claude Fable 5.1 and the Mythos counterparts. Leave the entry on the default 5-minute lifetime (TTL). While the user is idle, re-send the previous request shortly before the entry would expire, with these two settings:

```json
"max_tokens": 0,
"stream": false
```

The request refreshes the entry's timer and is billed only as a cheap cache read, with no output tokens. Time it from the start of the previous request, since that is when the timer began. Structured outputs and Message Batches reject `max_tokens: 0`; use the 1-hour TTL there.